Anthropic's RileyBot case study argues that schools must help students use AI safely and productively, because otherwise students will likely use AI tools on their smartphones without any school oversight. It adds that schools often struggle to find technology built for education. Adam Webster, architect of the Claude-powered K-12 assistant RileyBot, put it this way: "Most educational tools aren't built for education. They're just an afterthought - companies build their main product first, then create a school version."